A paralegal at a San Diego firm has been asked to collect announcements from two California agencies each week. One updates his feed reader without trouble, but he cannot find a subscription link for the other.

That matches what the reg-feed-watcher source catalog in Anthropic's claude-for-legal regulatory-legal plugin records, with URLs verified as of May 2026. The California Attorney General has an RSS feed that needs no authentication and covers press releases, CCPA enforcement and multistate actions:

```
https://oag.ca.gov/news/feed/729/oag.ca.gov
```

The California Privacy Protection Agency (CPPA), which covers CCPA regulations, enforcement and advisories, is listed as an HTML page at `https://cppa.ca.gov/announcements/`. No direct RSS URL was located for it. The catalog names the agency's email list, with sign-up on that page, as the primary channel, and suggests he monitor the page for changes or use manual entry.